To list the versions of an agent in Claude Managed Agents on Amazon Bedrock, a client sends a GET request to the agent's path with `/versions` on the end. The agent is identified by substituting its ID for `{agent_id}`, and the path starts with the `/anthropic/v1/agents` prefix shared by the other agent endpoints:

```
GET /anthropic/v1/agents/{agent_id}/versions
```

The API reference names this endpoint List Agent Versions.